The Messages API and Claude Managed Agents both offer the web search tool, which lets Claude answer from current web content, but they have opposite defaults. With the Messages API, search is something the developer adds: the request has to include a `web_search` tool in its `tools`. With Managed Agents, search is part of the agent toolset and is on by default as soon as that toolset is added, with no separate step to turn it on.